Starting a cloud recording in the Zoom Video SDK for Web can fail because the user lacks permission to record, or because recording is unavailable or already running. The Zoom plugin's example in anthropics/knowledge-work-plugins separates these cases in the catch block around `recordingClient.startCloudRecording()`. Missing permission shows up as `'INSUFFICIENT_PRIVILEGES'` and the other situation as `'INVALID_OPERATION'`, both read from `error.type`.

```javascript
try {
  await recordingClient.startCloudRecording();
} catch (error) {
  if (error.type === 'INVALID_OPERATION') {
    // Recording not available or already recording
  } else if (error.type === 'INSUFFICIENT_PRIVILEGES') {
    // User doesn't have permission to record
  }
}
```